Prompt caching reduces cost and latency for a message batch whose requests have a prompt prefix in common. A prefix is the content at the start of a prompt, and a message batch is a group of Claude Messages requests sent to the Message Batches API. One caveat applies: batch requests are asynchronous and can run concurrently and in any order, so cache hits inside a batch are provided on a best-effort basis.